An integration developer at a machine shop is extending Claude for Manufacturing, a reference plugin in the anthropics/claude-plugins-official repository, and wonders whether her new code can call the CAD tool's own commands. The shop may change design software in a few years, and she does not want to redo the work.

The plugin's CAD adapter reference, `cad-adapter.md`, answers this. Fusion is the only CAD backend the plugin reaches today, but nothing downstream of the adapter is supposed to depend on that. Skills are built to the adapter surface, which is the list of operations every backend has to expose, such as reading parameters or creating a variant document. They are not built to Fusion's command set directly. With that arrangement, a second CAD connector can be added later as an implementation of the same surface rather than as a rewrite of the skills.